A site reliability engineer points Claude Desktop on 3P (third-party deployments) at Google Cloud's Agent Platform using a Private Service Connect name. During a troubleshooting week she wants plainer requests, without experimental headers and fields, so that she has fewer variables to consider.

One key does it. When the base URL is at the provider's own host, MCP tool search (on-demand loading of MCP tool schemas) and Claude Code's experimental beta features are on by default from Claude Desktop 19.56994.0. Setting `toolSearchEnabled` to `false` turns off both.

The provider's Auto mode review is the exception: it is not turned off by this key. The same setting applies to Amazon Bedrock and Amazon Bedrock Mantle with a base URL at Amazon's host, including a VPC endpoint. Before 19.56994.0, tool search and the beta features are already off by default with these URLs.